For every calculation that Claude runs, a mortgage-comparison site logs three things from its Go backend: what was printed, any error text, and the exit code. A second kind of result block has appeared, and the developer wonders whether the logger must be rewritten.

Little has to change. In the Anthropic Go SDK, a `CodeExecutionToolResultBlock` has the same `Content.Stderr` and `Content.ReturnCode` as a `BashCodeExecutionToolResultBlock`. `Content.Stdout` is there too, with one exception: an encrypted result has no readable stdout. This block type can come back when another tool in the request lists code execution in its `AllowedCallers`. Branch on `Content.Type` so that encrypted runs log only the exit code and error text:

```go
case anthropic.CodeExecutionToolResultBlock:
    switch b.Content.Type {
    case "code_execution_result":
        fmt.Println(b.Content.Stdout, b.Content.Stderr, b.Content.ReturnCode)
    case "encrypted_code_execution_result":
        fmt.Println(b.Content.Stderr, b.Content.ReturnCode)
    default:
        fmt.Println("error:", b.Content.ErrorCode)
    }
```